Trading, investing, wealth management, and neo-banking are all reachable from one account on a platform with millions of users spread over 75 countries. That platform is etoro, a multi-asset social trading and investing company. In Anthropic's customer stories, etoro appears under the financial services industry, with a company size of large, a location of EMEA, and Claude Code as its product.